Claude Startups is Anthropic's program for early-stage founders who are building their companies on Claude. Its members get access to three kinds of benefit: offers, tools, and events. Anthropic describes these benefits as help for founders in running their business using Claude. The program admits members by cohort, through an application.